# Laying out storage for browser uploads

Before enabling `file_upload`, an optional and off-by-default member of Claude's browser use tool (`browser_toolset_20260801`), decide where uploadable files live. The member places files directly on an `<input type="file">` element, which works more reliably than steering a native file chooser. Its safety rests on what the executor, the code running the browser, agrees to read.

**Why layout matters.** Claude composes file paths while untrusted pages are in its context. An executor that accepts any path lets a malicious page direct the upload of any readable file to a site under its control.

**Two separate directories.**

```text
/srv/agent/uploads/    allowlisted; only files meant for this task
/srv/agent/downloads/  browser downloads; never an upload source
```

If these were one directory, every file a page caused the browser to download would become uploadable.

**Where the executor can read the application's files,** Claude supplies `paths`. This is the same kind of deployment in which a download's `path` gets populated. Each path is resolved first, so that symlinks and `..` segments can't escape the directory:

```python
from pathlib import Path

UPLOADS = Path("/srv/agent/uploads").resolve()

def allowed(path: str) -> bool:
    return Path(path).resolve().is_relative_to(UPLOADS)
```

**Where it can't,** Claude supplies `document_ids`, identifiers for files the application has staged for the browser. Their meaning is the application's choice, and lookup is limited to the current task:

```python
def staged_file(task_files: dict, document_id: str):
    return task_files.get(document_id)  # None means refuse
```

A single call can include `paths`, `document_ids` or both, and at least one is required. When both arrive, each passes its own check. An executor that can't resolve paths and confine them to the allowlisted directory should leave the member disabled.